**Q: So I've got joins working in my little Zoom attendance tool, and now I'd love to know when people leave, and ideally why. Does the WebSocket feed tell me that?**

It has an event for that: `meeting.participant_left`, triggered when a participant leaves a meeting. The WebSockets event reference in the partner-built Zoom plugin for Claude shows this `participant` object nested in `payload.object`, the event-specific part of the message:

```json
"participant": {
  "id": "participant123",
  "user_name": "John Doe",
  "leave_time": "2024-01-25T10:45:00Z",
  "leave_reason": "left the meeting"
}
```

The sample has four fields: `id`, `user_name`, `leave_time` and `leave_reason`. The last two give you the when and the why. Unlike the plugin's `meeting.participant_joined` sample, this one has no `user_id` or `email`.